**Inference hooks: a hold on content until a server decides**

In Claude Enterprise, Inference hooks is the name for a check that runs before Claude processes content. Each item selected for checking goes to an AI security server that the organization chooses. The item waits there until the server answers with a verdict, either allow or deny. The default selection is prompts and tool calls. A beta option extends checking to uploaded files and to their Microsoft Purview sensitivity labels, also called MIP labels. Organizations outside Claude Enterprise don't have the feature.